The pilot in Anthropic's guide "How to prepare for AI-driven code modernization projects" is the end-to-end run on a small part of the codebase, and it doubles as the basis for a cost estimate. The team measures token usage during the pilot and extrapolates to the rest of the run. Anything the pilot couldn't see, such as reconciliation on a live codebase, is treated as an unknown. What results is an estimate of the cost floor for the full modernization.